A registry that answers a Claude Code plugin archive download with a redirect to a different scheme, host, or port will see the follow-up request arrive without the configured authentication headers. Leaving the archive URL's origin strips everything the marketplace operator configured: the values in `headers` and the output of the `headersHelper` command, which prints headers as JSON. It makes no difference whether they came from the plugin's entry or from the marketplace's `url` source.